**Troubleshooting: documents for Claude Fable 5 that seem to be missing**

*Symptom: a search for a Claude Mythos 5 system card keeps landing on a document that also names Claude Fable 5.*

That document is the right one. Anthropic wrote one system card for the two models and published it at anthropic.com/claude-fable-5-mythos-5-system-card. It reports the safety evaluations and the deployment decisions for Claude Fable 5 and for Claude Mythos 5, the model offered separately for defensive cybersecurity workflows and available only to organizations verified through Anthropic's verification programs.

*Symptom: the system card was opened in the hope of reading the instructions Claude Fable 5 runs with in the Claude apps.*

A system card and a system prompt are different documents with similar names. The system prompt that Claude Fable 5 uses on claude.ai and in the Claude apps is published with the Claude Platform release notes, among the system prompts at platform.claude.com/docs/en/release-notes/system-prompts/overview. The Claude Fable 5 entry sits under the anchor `#claude-fable-5`.

*Symptom: two services name the model differently, and it is unclear whether both mean Claude Fable 5.*

The identifier depends on the platform. The Claude API, Microsoft Foundry, Claude Platform on AWS and both Google Cloud offerings (Google managed and Anthropic managed) use `claude-fable-5`. Amazon Bedrock uses `anthropic.claude-fable-5`, and Amazon Bedrock (bedrock-runtime) uses `global.anthropic.claude-fable-5`. For the general rules on how model IDs, aliases and pinned snapshots work, read "Model IDs and versioning" at platform.claude.com/docs/en/about-claude/models/model-ids-and-versions.